Time to first visible output treats a tool call and text alike. For a Claude API response, it measures how long passes before a person or the application receives output it can use, and two events qualify: the first text, or the start of a tool call. A response that opens with a tool call has produced its first visible output at the moment that call starts. Thinking does not qualify, so when the model thinks first, the measure ends only after that thinking is done.